**Practice problems: can this setup use Enterprise Frontier Safeguards?**

All four problems concern Enterprise Frontier Safeguards (EFS), a beta offering that is turned on per workspace, on Claude Models on Google Cloud (Anthropic managed).

**Problem 1.** A research tool and a build bot share the Default Workspace. Only the research tool should use EFS. What has to change?

*Solution.* The research tool moves to a separate workspace. The Default Workspace can't use EFS at all, and in any workspace where EFS is on, it covers every request to every model, so two applications sharing a workspace get the same treatment.

**Problem 2.** An existing workspace is on Legacy Zero Data Retention (ZDR). Can an admin select the **Enterprise Frontier Safeguards** card for it?

*Solution.* No. The Claude Console doesn't allow that selection. The admin creates a new workspace and selects the card while creating it. A company that has both Legacy ZDR and a Business Associate Agreement (BAA) with Anthropic uses EFS in a new organization.

**Problem 3.** Which one keeps an organization from getting EFS on this platform: a BAA, or HIPAA readiness?

*Solution.* HIPAA readiness does, once it is turned on. A BAA alone is no obstacle here, although it rules out EFS on two other platforms and HIPAA readiness requires one. Workloads with protected health information (PHI) belong in a separate organization that has HIPAA readiness on.

**Problem 4.** An approved company wants to extend EFS to its customers, and it also takes part in the Cyber Verification Program. Which part needs Anthropic's approval?

*Solution.* The customer offering does, because EFS is for internal use only unless Anthropic approves otherwise. The Cyber Verification Program can be combined with EFS. Some other Anthropic access programs can't, so the company tells its account team or Anthropic support which programs its organizations use.